**Declining an added directory without leaving Claude Code**

A user who does not trust an added directory but still wants the session to begin can answer No at startup, and in most cases Claude Code carries on without that directory. A user who wants to exit presses Esc. This behavior of the `--add-dir` trust prompt was introduced on December 3, 2026, in Claude Code 2.1.336, replacing an exit on No.